Volunteering for a community choir, Olu built a small site that schedules rehearsals on members' Zoom accounts. Browsing the users table, he sees each member's Zoom credential sitting there as readable text and asks whether that is acceptable.

The token lifecycle guide in the OAuth skill of the partner-built Zoom plugin, from Anthropic's knowledge-work-plugins repository, says tokens should be encrypted at rest, meaning encrypted before they are written to the database. Plain-text storage is marked as wrong. An access token is what authenticates API requests to Zoom. The guide's example encrypts it with a key first and stores the result:

```javascript
const encrypted = encrypt(access_token, CIPHER_KEY);
await db.query('UPDATE users SET token = ? WHERE id = ?', [encrypted, userId]);
```

The same guide gives AES-256 as the minimum for encrypting tokens at rest.